A host change in the **OTLP endpoint URL** of a Claude OpenTelemetry destination, the setting that says where the Claude API sends spans, affects two other settings. The header values have to be entered again. And if the destination has a **Traces endpoint URL**, that URL must either get the same new host or be cleared.